On a throwaway machine, a biologist who writes her lab's software wants to watch a sequence-file sorting agent run real commands once, without building any container images.

A local worker for her self-hosted Claude Managed Agents server fits. In a new shell where `ANTHROPIC_API_KEY` isn't set, she runs the three `export` lines that `cma-server-admin bootstrap` printed. That command also prints a start command, but she uses these instead:

```bash
mkdir -p "$HOME/cma-workspace" "$HOME/.config/cma"
cat > "$HOME/.config/cma/worker.inputrc" <<'EOF'
$include /etc/inputrc
set disable-completion on
EOF
histchars= HISTFILE=/dev/null INPUTRC="$HOME/.config/cma/worker.inputrc" \
  ant beta:worker poll --workdir "$HOME/cma-workspace"
```

The `mkdir -p` step comes first because the worker doesn't create its working directory. The three settings in front of `ant` make the shell behind the `bash` tool run each command as the agent wrote it. This worker is for the local experiment and nothing else, and the agent's commands can read everything that she can.